Reconfigure is the re-run mode of the Claude for Manufacturing `onboarding` skill, used when shift patterns change, connectors come online or sites are added. A re-run touches only what changed. Claude is told to show current against proposed side by side, change only what the user confirms, never overwrite silently and never wipe unrelated configuration. Saying "Here's more" re-runs Step 2, the bulk document drop, over the new files only, then the steps those files route to, each as "confirm or correct".